A workshop instructor has finished the morning class and wants a clean copy of the demo for the afternoon group. One attendee's trip is still being planned.

The road trip planner quickstart in anthropics/claude-quickstarts resets with two scripts:

```bash
./agents/teardown.sh
./agents/setup.sh
```

Teardown archives the Claude Managed Agents resources that the app uses: the sessions, both agents (the planner and the reviewer), the vault with its credentials, and the environment. It then removes `claude-lock.json`, the file that records the resource IDs. Setup provisions a fresh copy.

The attendee's running session is handled too. Teardown interrupts a session that is still running, waits up to 20 seconds for it to go idle, and archives it. IDs that an earlier version of the quickstart left in `.env` are archived and removed as well.